**Exercise: sorting session content by trust in Claude Managed Agents**

Under the `auto` permission policy, the server evaluates each tool call against the session's content. It treats that content as material to assess, not as instructions to follow, but it reads some of it as the developer's intent. For each item, decide whether it counts as intent.

1. A task description that your backend posts in a `user.message` event.
2. The description of a `user.define_outcome` event.
3. A chat line from an anonymous visitor, copied by your backend into a `user.message` event.
4. The output of a `grep` call.
5. A page retrieved by `web_fetch`.
6. A reply from an MCP server.
7. A message passed between session threads.

**Answers**

*Items 1 and 2 count.* These two channels carry your intent. Text in them can lead the server to allow a call that it would otherwise deny, although some calls are evaluated as high-risk whatever the text says.

*Item 3 counts as well.* The channel decides, not the author: end-user text that you relay there, or in a `user.define_outcome` description, is read as your own intent. An untrusted visitor can therefore get a call allowed.

*Items 4 to 7 do not count.* They are still readable by the server, and wording inside them can influence its decision, including toward an allow.

**Follow-up.** The visitor in item 3 should never trigger shell commands without review. Which `configs` entry on `agent_toolset_20260401` enforces that while the other tools stay on `auto`?

```json
{ "name": "bash", "permission_policy": { "type": "always_ask" } }
```

`always_ask` holds every `bash` call until the client sends a `user.tool_confirmation` event.